**The empty Message object at the opening of a Claude API stream**

A streamed response from the Claude API opens with a Message object whose content is empty. Content blocks come afterward, each with its own start, delta and stop events, so an empty object at the beginning is expected. The event that delivers this initial Message is named `message_start`. The detail was noted in the end-to-end evaluation of the Claude Cookbook RAG guide, dated July 2, 2024.